**Checking a Claude Tag Bundle's credentials from the terminal**

With a Bundle ID (a string starting with `capp_`) in the variable `BUNDLE_ID` and an API key in `ANTHROPIC_API_KEY`, one command shows the credentials that a Claude Tag Bundle holds:

```bash
curl https://api.anthropic.com/v1/organizations/claude_tag/bundles/$BUNDLE_ID/credentials \
    -H 'anthropic-version: 2026-10-21' \
    -H 'anthropic-beta: experimental-claude-tag-2026-10-21' \
    -H "Authorization: Bearer $ANTHROPIC_API_KEY"
```

The request is a GET with three headers and no body. It calls the Claude API's beta endpoint named List Bundle Credentials, which answers with JSON that contains no secrets.